**Q: Found a vuln in the Claude Security plugin. I just open a GitHub issue on the repo, right?**

No. The security policy of the Claude Security plugin for Claude Code says not to open a public GitHub issue for a security report. Security issues are to be reported privately, through Anthropic's responsible disclosure program. The current reporting channel and the program's safe-harbor terms are published at https://www.anthropic.com/responsible-disclosure-policy, so check that page for where to send the report. Although the plugin's files live in the public anthropics/claude-plugins-official repository, its issue tracker is the wrong place for a vulnerability.